Reading through her logs, Hana, a developer at a publishing company, notices something odd. Her AI agents keep broadcasting messages such as "found a useful reference" that ask no one to do anything; they only pass along what was learned.

Her system is a message bus, in which agents publish events and a router delivers them to subscribers. Anthropic's April 10, 2026 post on multi-agent coordination patterns names this exact symptom as a sign to switch: if agents in a message bus system are publishing events to share findings rather than trigger actions, shared state is a better fit. Shared state lets agents read and write a persistent store directly, which suits work that accumulates into a knowledge base, whereas the bus suits discrete events in a pipeline. Hana can check whether her messages mostly inform or mostly trigger, and move informing traffic into a shared store.